**I'm a newer rep, and my mornings disappear into collecting notes before calls. Does Anthropic's sales team do anything in Claude Cowork for that part of the day?**

They do. One workflow in Anthropic's on-demand webinar "How Anthropic's sales team run their week with Cowork" is a daily briefing that assembles a seller's data before the first meeting of the day. The webinar also calls it a "daily prep stack." It is among the Claude Cowork workflows that the presenters, Travis Bryant and Brittney Tong of Anthropic's sales team, use every week, and it is shown alongside a Friday forecast and an overnight account-scoring routine.